**HTML and CSS for "Link your Claude organization"**

The button called "Link your Claude organization" comes with HTML and CSS that Anthropic documents for Claude Platform OAuth apps. It belongs to Linked billing, the feature through which a customer approves an app and pays for the Claude API requests that the app bills to them. The published code covers the button's markup and styling, while the approval itself takes place on Anthropic's page at `auth.claude.com`. Linked billing is in beta: endpoints, parameters and behavior can change, and production use might not be appropriate.